**Getting a finished chart instead of instructions**

Amara, an operations analyst, is used to chat assistants that describe how to build a chart and leave the building to her. She wants to ask in Slack and receive the chart itself.

Claude Tag delivers that because every session runs in an ephemeral sandbox, a temporary but real working environment in the cloud. Inside it Claude can read documents, run code, build charts, and open pull requests. The sandbox runs the same engine that powers Claude Code on the web, Anthropic's agent for writing and running code, and that is why the results are working artifacts rather than chat.

Amara tags `@Claude` in her channel and asks for weekly volumes as a chart. Claude runs the code in the sandbox, not on her computer, and posts the chart in the thread.